A short labeling job that is measurably too slow even at `low` effort is a case for removing reasoning from the whole turn. On Claude Haiku 5.5, and likewise on Claude Opus 5, the Messages API allows that as long as effort doesn't exceed `high`. The value those two models accept is `"disabled"`, passed as the `type` of `thinking`, as this Python SDK call shows:

```python
import anthropic

client = anthropic.Anthropic()

response = client.messages.create(
    model="claude-haiku-5-5",
    max_tokens=1024,
    thinking={"type": "disabled"},
    messages=[{"role": "user", "content": "Label as positive or negative: It broke in a day."}],
)
```